Parents ask a school's chatbot about field trips, and the bot sends Claude three documents: the handbook, the term calendar and the bus schedule. The developer wants a small source label after each statement instead of a single list at the bottom.

The response shape of the Claude API's citations feature supports this layout. With `citations.enabled=true` on all three documents, an answer might be split into multiple text blocks. Each block can contain a claim and a list of citations that support it. The app loops over the blocks in order, prints each one's text, and adds labels from that block's citations.

A citation names its source by document index, which is 0-indexed over the list of all documents in the original request. Sent in the order above, the handbook is 0, the calendar is 1 and the bus schedule is 2.